A person who asks Claude which train to take, or how to travel by rail from one Indian city or station to another, is making the kind of request that one skill of the RailCore plugin is intended for. Given two places and a date, it plans the Indian Railways journey with RailCore. That skill is called `plan-train-journey`.